**Q: IT told us they've registered the company's private plugin marketplace for Claude Code. I'm new here. Should I still run the add command on my laptop?**

Not if they registered it through managed settings. In that case your organization has already made the marketplace known to Claude Code, and you skip the add step.

A marketplace is a catalog of plugins, and a private one lives in a repository that needs credentials to clone. The `/plugin marketplace add` command in a session and `claude plugin marketplace add` in the shell are for marketplaces you add on your own. For those, Claude Code clones with the git credentials already on your machine and never prompts.